**Q: We're weighing an expansion and I want an optimistic, a middle and a pessimistic view, each with odds attached. I believe the `creating-financial-models` cookbook skill can do that. Am I right?**

You are. Scenario planning in `creating-financial-models`, a custom skill in Anthropic's claude-cookbooks repository, builds best, base and worst case scenarios. Its inputs are the scenario definitions and assumptions, probability weights for the scenarios, and the key performance indicators to track. The outputs are a scenario comparison table, probability-weighted expected values, a decision tree visualization and risk-return profiles. The skill even includes an example request close to your case: "Develop three scenarios for this expansion project with probability weights".